Ingrid, a data engineer, is filling in the settings block at the top of a helper's file for her Claude Code plugin. She wants to know which lines are mandatory and which she can leave out.

That block is the YAML frontmatter of an agent file. The frontmatter summary in the plugin-dev toolkit's agent-development skill marks four fields as required: `name` (lowercase-hyphens), `description` (prose triggers), `model` (inherit, sonnet, opus or haiku) and `color` (a color name). One field, `tools`, is optional and takes an array of tool names such as `["Read", "Grep"]`. If `tools` is omitted, the agent has access to all tools.

The skill's minimal agent uses only the required four:

```markdown
---
name: simple-agent
description: Use this agent when [condition]. Typical triggers include [trigger 1] and [trigger 2]. See "When to invoke" in the agent body.
model: inherit
color: blue
---
```